**Sessions stranded after a machine disappears**

Cheap, interruptible servers run the workers behind a podcast network's show-notes agent. Sometimes a server vanishes just after claiming a work item and before acknowledging it. The developer keeps a spreadsheet of suspicious sessions and checks it by hand.

The agent runs on Claude Managed Agents with a self-hosted environment, and its Go code uses `environments.NewWorkPoller()`, the SDK helper that polls the work queue and passes each claimed session to your loop. That poller has an option for this case: `ReclaimOlderThanMs` (Python: `reclaim_older_than_ms`; TypeScript: `reclaimOlderThanMs`). Give it a number of milliseconds, and it reclaims work items that were claimed but never acknowledged within that time. A value of 30000, for instance, covers items left unacknowledged for 30 seconds.

Managed Agents is a beta feature (`managed-agents-2026-04-01`) on the Claude API and Claude Platform on AWS.